**Medidata's MCP Connector for Claude**

Medidata's MCP Connector for Claude is listed in the Claude marketplace under the name Medidata, with the description "Clinical trial software and site ranking tools." According to that listing, the connector provides two tools for Medidata users. The first, Platform Help, answers questions from Medidata's platform documentation. The second, Predictive Site Ranking, lets Intelligent Trials customers rank clinical trial sites during protocol planning.